**Team convention: always write the thinking mode into Claude API requests**

Our TypeScript services call Claude through `@anthropic-ai/sdk`. Features that need reasoning follow the template below.

```typescript
const response = await client.messages.create({
  model: "claude-opus-5-6",
  max_tokens: 16000,
  thinking: { type: "adaptive", display: "summarized" },
  output_config: { effort: "high" },
  messages: [{ role: "user", content: "What is 27 * 453?" }],
});

for (const block of response.content) {
  if (block.type === "thinking") {
    console.log("Thinking:", block.thinking);
  } else if (block.type === "text") {
    console.log("Response:", block.text);
  }
}
```

**Rule 1: choose adaptive thinking.** On Fable / Mythos 5/5.1/5.2, Opus 4.6+ and Sonnet 4.6+, `thinking: { type: "adaptive" }` is the recommended mode, in place of a fixed `budget_tokens` allowance. Only older models use `{ type: "enabled", budget_tokens: N }`.

**Rule 2: spell the mode out even where it is the default.** An absent `thinking` field has meant different things. Opus 4.7 and Opus 4.8 read it as no thinking, while Claude Opus 5 reads it as adaptive thinking. Writing `{ type: "adaptive" }` requests thinking on all three. On Claude Opus 5.6, the template's model, thinking is always on and the explicit value is equivalent to omitting it.

**Rule 3: check `block.type` before reading a block.** The reasoning is in `block.thinking` when the type is `"thinking"`, and the answer is in `block.text` when the type is `"text"`. Do not write `response.content[0].text`, which TypeScript rejects without narrowing.

**Rule 4: keep `display: "summarized"` wherever reasoning is logged.** On Claude Opus 5.6 the thinking text is empty without it.